**Back on the Claude API after a long break. I remember model names ending in a date. When did that stop, and what's the pattern these days?**

It stopped with the Claude 4.6 generation. That generation and everything after it use a dateless ID:

```text
claude-{name}-{major}[-{minor}]
```

The square brackets mark a segment that only some releases have. Claude Opus 4.7 has a minor version, so its ID is `claude-opus-4-7`; `claude-sonnet-4-6` and `claude-opus-4-8` are built the same way. A major-version release leaves the minor segment out, which gives `claude-opus-5` for Claude Opus 5 and `claude-sonnet-5` for Claude Sonnet 5.

The dated style you remember still applies to models before the 4.6 generation, for example `claude-haiku-4-5-20251001`.